**`text` output under a task budget**

`text`, the content of Claude's written answer, is deducted from a task budget just as thinking and tool calls are. Task budgets are advisory token allowances for an agentic loop, available in beta on the Claude API with `task-budgets-2026-03-13`. Request 3 of Anthropic's audit example ends with a 6,000-token findings report and also brings in a 1,200-token grep tool result, for a deduction of 7,200. When Claude stops with `stop_reason: "end_turn"`, `remaining` is near 81,000 of the original 100,000.